The Claude Team plan for scientists, the discounted Team subscription for verified academic and non-profit research groups, handles prepaid annual time with an account credit. When its discount is applied partway through the annual term of an existing Claude Team plan, the unused portion of that prepaid term becomes a credit on the workspace's billing account. It is not a refund, so no money goes back to the original payment method.